Operations staff at a shipping-label company launch every Java service with the same startup flags, and one of them, `-Dhttps.proxyHost`, names the office proxy. A developer adding Claude-written delivery notices wonders whether she has to read that property herself and wire it into the client.

She doesn't. The Anthropic Java SDK client uses the JVM's proxy settings by default, and `-Dhttps.proxyHost` is one of those settings. A client built with no proxy code follows the configuration that the JVM was given:

```java
import com.anthropic.client.AnthropicClient;
import com.anthropic.client.okhttp.AnthropicOkHttpClient;

AnthropicClient client = AnthropicOkHttpClient.builder()
    .fromEnv()
    .build();
```

If she later wants the proxy set in code, the builder has a `proxy()` method that takes a `java.net.Proxy` object holding the proxy's hostname and port. For the current setup, the existing flag is what the client uses.